"How T-Mobile uses Claude to reimagine the customer experience" is an article that Anthropic published on claude.com on December 17, 2026. It appeared in the Enterprise category, with Claude Code as the featured product. The article described how T-Mobile had expanded its use of Claude across its software engineering teams, and how Claude was playing a growing role across the company's software development lifecycle.